The founder of a two-person startup watches her usage closely. She likes the idea of follow-up suggestions after every answer, but suspects that producing them means paying to process the whole long conversation again.

The README of the next-steps plugin, in the anthropics/claude-plugins-community repository, describes a smaller cost. On the `turn.complete` hook, the plugin forks the session with `$.model.fork`, and that fork is asked for likely next prompts. The fork shares the session's prompt cache, and for that reason it costs about one short reply.

The figure is approximate, so her budget estimate is roughly one extra short reply for each turn that produces suggestions. Not every turn does: the `minAnswerChars` option, default `80`, skips suggestions after answers shorter than that value.